**How the critical-path check treats quoting in `-c` scripts**

Claude Code's critical-path check, which protects directories such as the filesystem root from `rm` and `rmdir`, accounts for how a shell `-c` script is quoted. With double quotes, the invoking shell expands the script's variables before the inner shell receives it. The following command therefore expands to a removal from the filesystem root once per match, and Claude Code treats it as a critical-path removal:

```bash
find . -name '*.tmp' -exec sh -c "rm -rf \"$1\"/*" _ {} \;
```

A single-quoted script that binds `$1` to a real value isn't flagged:

```bash
sh -c 'rm -rf "$1"/*' _ {}
```